**Troubleshooting: Claude Code fullscreen rendering inside tmux**

Fullscreen rendering, the Claude Code CLI's research-preview mode that draws on the alternate screen buffer and supports the mouse, works inside tmux. These symptoms have known causes.

**The wheel does not scroll Claude Code while another pane is active.** Turn on tmux's mouse mode by adding this line to `~/.tmux.conf`, then reload the config:

```bash
set -g mouse on
```

**The wheel does nothing and a double-click corrupts the terminal.** Check whether you started tmux with `tmux -CC`. That is iTerm2's tmux integration mode, in which iTerm2 renders each pane as a native split instead of letting tmux draw to the terminal. The alternate screen buffer and mouse tracking do not work correctly there, so do not enable fullscreen rendering in those sessions. Plain tmux inside iTerm2, without `-CC`, is fine.

**Redraws flicker more than they do outside tmux.** Synchronized output is not implemented in tmux releases through the 3.6 series. At startup Claude Code probes for synchronized-output support and uses it when the terminal reports it. Upgrade to the newest tmux, or give Claude Code its own terminal tab outside tmux.

**tmux copy mode does not see what you highlighted.** While Claude Code captures mouse events, a click-and-drag selection exists inside Claude Code and not in the terminal's selection buffer. Native copy-on-select stops working, and tools such as tmux copy mode and Kitty hints cannot see the selection. Mouse capture is the most common friction point in this mode, especially inside tmux or over SSH.